A delivery manager at an online retailer sees that agents now finish coding tasks within hours, and he wants to predict where trouble will show up next. Anthropic's AI-native SDLC playbook, a guide to the software development lifecycle (SDLC), names three consequences of a build phase that runs faster than the traditional process allows. First, the bottleneck moves to the steps on either side of build, mainly plan, review/test and deploy, which still run at human speed. Second, controls stop matching reality. Reviewing each line by hand made sense when a person had written it, but it can't keep up once agents write most of the diff. Third, governance costs rise, because exceptions still route through meetings and committees that meet weekly or monthly. He can check his planning steps, review practice and exception process against those three points.